Three recurring jobs take up much of Marcus's time as the owner of a twelve-seat café. He works out what he will owe his staff on payday, he wraps up the books when the month ends, and he tries to get his bearings at the start of each week. So far he has managed with a spreadsheet and sticky notes.

The Claude for Small Business plugin includes a workflow for each of these jobs: plan payroll, close the month, and get a Monday brief. Marcus installs the plugin and customizes it for his café, following the Claude Academy resource "How to install and use the Claude for Small Business plugin". To see the three workflows in action, he can turn to "Using Claude for your small business", also on Claude Academy, which shows what Claude does at each step.